**`~/.ssh` and Claude Science under WSL**

Ubuntu's `~/.ssh` folder is where Claude Science reads SSH settings when its Linux version runs under Windows Subsystem for Linux (WSL). It doesn't read the SSH settings in Windows. If an SSH host can't be added, copy the host's entry from `C:\Users\<you>\.ssh\config`, along with its key file, into Ubuntu's `~/.ssh` folder. Then run `chmod 600` on them. The standalone Claude Science app has closed: access ended on December 16, 2026 (January 8, 2027 for Enterprise), and Claude Science is now in Claude.